A consultant who writes code-review checklists for clients keeps a separate copy of her instructions for each AI tool those clients use. She'd like to write the version for Claude once, in a form that other tools can read too.

The open Agent Skills specification is what she needs. A skill is a directory containing at minimum a skill.md file with a name, a description and instructions. By following the guidelines at agentskills.io, she creates skills that can work across platforms that adopt the standard. That condition matters, so she checks which of her clients' tools have adopted it.

Within Anthropic's products, skills are available on Claude Free, Pro, Max, Ultra, Team and Enterprise plans with code execution enabled, and in beta for Claude Code users and API users using the code execution tool.